**Q: A colleague said there's also a separate spec for the old Zoom v1 API, in its own repo, and that it's deprecated too. Is that right?**

Your colleague is right. The OpenAPI reference in the partner-built Zoom plugin, found in the anthropics/knowledge-work-plugins repository, lists a spec for Zoom API v1, which it labels legacy. The spec lives in github.com/zoom/api-v1, a different repository from the v2 spec's github.com/zoom/api. It is a Swagger 2.0 JSON file, its status is deprecated, and it covers about 93 endpoints. One detail can confuse people: the download in the v1 repository is also named openapi.v2.json, so check which repository a file came from before assuming which API it describes.